Sixty crew channels, sixty rounds of clicking: that is how a solar panel installer has been adjusting Claude's behavior in Slack, and its developer would rather script the job.

The Claude Tag API fits, because it writes the settings that govern Claude in Slack channels and workspaces, such as whether Claude is on and which model is the default. Two conditions come first. The API is available only to Claude Enterprise organizations, so the developer confirms that the installer is one before building anything. The API is also in beta, and its beta header is:

```
experimental-claude-tag-2026-10-21
```

The developer stores that exact string in the script's configuration. An organization that isn't on Claude Enterprise has no access to the API.